**How is "still running" decided when threshold compaction happens in the middle of an async job?**

The conversation decides it. With the `compact_20260112` edit on the Claude Messages API, find the call's latest `tool_result` before the `compaction` block. If that result has `status: "running"`, the async call was still running at the block.

In that case, keep the messages that come before the block, and go on keeping them after the call ends. While they're present, the call accepts its later results as usual, whether or not the block holds a summary. If you drop them, a request that carries a later result of the call returns a 400 error. For example, a data export marked running before the block needs those earlier messages when you send its final output.